**Q: We handle PHI and use Claude through Microsoft Foundry. I know our Microsoft seller can take a zero data retention request. Is that also who I go to for the HIPAA setup, and where are the requirements written down?**

For the HIPAA configuration on your Azure subscription, make the request through your Anthropic account team. That differs from legacy zero data retention (Legacy ZDR), which can be requested through either the Anthropic account team or the Microsoft seller.

The requirements and covered features are in Anthropic's HIPAA Implementation Guide, at https://trust.anthropic.com/resources.

The configuration is one part of HIPAA readiness for protected health information (PHI). You also need a Business Associate Agreement (BAA) with Anthropic and, for deployments hosted on Azure, a BAA with Microsoft.